A newsletter tool has an agent that drafts the Monday edition on a schedule. The editors want a dashboard showing that the job started and how the draft is progressing, and the developer has been matching sessions to schedule times by guessing from timestamps.

Scheduled deployments in Claude Managed Agents (beta) provide the link directly. A deployment starts agent sessions on a cron schedule and records each attempt as a deployment run. A successful attempt creates an active session, and its run contains the associated `session_id` (Java `sessionId`, PHP `sessionID`, C# and Go `SessionID`). To follow the session's lifecycle from there, the dashboard tracks session events through the event stream or webhooks.

Webhooks also cover the schedule itself. Deployment lifecycle changes and the outcome of each scheduled run are delivered as webhook events, in two groups among the supported event types: Deployment events and Deployment run events.